A regional broadcaster has stood up its own compute for all employees and wants Claude's Slack sessions to run there without an admin clicking through forty channels. Can a script do it?

Mostly, yes. The Claude Tag API (in beta, for Claude Enterprise organizations only) accepts a self-hosted runner pool's `ccpool_` ID as `environment_id`, and putting a channel or workspace on a pool that every member may use is allowed. The script sends the ID inside `settings` with Update Slack Channel or Update Slack Workspace. A pool that the organization doesn't have returns `404`.

Two cases return `400` with `runner_pool_restricted`. One is a target pool that is restricted, meaning only some members may use it. The other is a level that is currently on a restricted pool, since its environment can't be changed by API. An organization owner handles those moves in claude.ai.